**How to set up Claude Cowork for retro prep**

These steps prepare Claude Cowork to write a sprint retro and an on-call handoff.

**1. Add connectors.** A connector lets Claude work directly with one of your systems. Add one for each tool you want Claude to use. You control the permissions and access.

- *Linear* reads the closed cycle: what was planned, what shipped, what carried over and why.
- *Slack* pulls the team and on-call channels for context the tickets don't capture, such as why an item slipped or the 2am page.
- *PagerDuty* is optional. It lists every page in the rotation, so toil is counted rather than estimated.

**2. Set a working folder.** Put three files together: your retro template, the running action-items list, and last sprint's retro. For example, `Platform / retros / 2026-sprint-08` could hold `retro-template.md`, `retro-action-items.md` and `sprint-07-retro.md`. Claude reads the format from this folder and writes both new documents back to it, next to their predecessors.

**3. Create a project from the folder.** With a project, your team's definition of "shipped" and its discussion-prompt style carry over every cycle.

**4. Run the prompt.** With the folder selected in Cowork's chat bar, paste the following, replacing the channel names with your own:

```
Read the just-closed Linear cycle and two weeks of #team-platform and #oncall-platform. Write the sprint retro (shipped, slipped with reasons, themes worth discussing) and a separate on-call handoff (open alerts, toil, what the next rotation should watch). Pull quotes where they help. Keep each section to what's discussable in a 30-minute meeting.
```